**We want the server to judge most calls, our GitHub MCP tools included, but shell commands should always stop for a person. Can one agent do both?**

Yes, Claude Managed Agents (beta) lets you mix permission policies within an agent. Make `auto` (the server evaluates each call) the default on both toolsets, then override `bash` with `always_ask` (each call waits for approval). With the Python SDK:

```python
agent = client.beta.agents.create(
    name="Ops Agent",
    model="claude-opus-5-6",
    mcp_servers=[
        {"type": "url", "name": "github", "url": "https://mcp.example.com/github"},
    ],
    tools=[
        {
            "type": "agent_toolset_20260401",
            "default_config": {"permission_policy": {"type": "auto"}},
            "configs": [
                {"name": "bash", "permission_policy": {"type": "always_ask"}},
            ],
        },
        {
            "type": "mcp_toolset",
            "mcp_server_name": "github",
            "default_config": {"permission_policy": {"type": "auto"}},
        },
    ],
)
```

The `configs` entry takes precedence over the toolset default for `bash` alone, so the other built-in tools and the `github` tools stay under `auto`.